Staring at an empty token payload, a data engineer needs to know which fields to fill before her unattended ingestion job signs it and asks for access to a Model Context Protocol (MCP) server.

Her job is using a JWT assertion under the MCP OAuth Client Credentials extension: a JSON Web Token signed with the client's private key as proof of identity. Such an assertion typically includes five claims:

- `iss`: the client ID, acting as the issuer
- `sub`: the client ID again, as the subject being authenticated
- `aud`: the authorization server's issuer identifier, which is the `issuer` value from its metadata, as the only value
- `exp`: the expiration time
- `iat`: the issued-at time

The client ID thus appears twice, in both `iss` and `sub`, while `aud` identifies the authorization server.